**Going back to the older MCP behavior on a Bedrock install**

Tomasz maintains his team's Claude Code setup on Bedrock. After an update, an internal tool server reached directly over HTTP acts differently, and he wants to test whether the way Claude Code talks to it is the cause.

A default did move. Claude Code 2.1.274 (September 17, 2026) switched Bedrock, Vertex, Foundry and telemetry-disabled installs to the v2 MCP client, and to MCP 2026-07-28 negotiation with direct HTTP servers. MCP is the open standard that connects Claude Code to tool servers. Other installs already had these defaults, so the change brought the four groups in line with them.

The release named two opt-outs, and Tomasz can set one or the other:

```bash
export MCP_SDK_GENERATION=v1
# or
export MCP_PROTOCOL_NEGOTIATION=legacy
```

Running `claude --version` tells him whether his install is 2.1.274 or later.